Starting a meeting as host through the Zoom Meeting SDK involves an input called `zak`, which is listed only for that case. Another input, `sdkSecret`, belongs on the server alone. Alongside `sdkKey`, `meetingNumber`, `role` and `passcode`, these make up six auth inputs to ask a developer about early in troubleshooting. The list comes from "Forum-Derived Top Questions (Meeting SDK)", a reference file in the partner-built Zoom plugin for Claude.